**Keeping `tool_result` blocks free of user words on Claude Sonnet 5.5**

A `tool_result` block is the wrong container for anything the user typed. Of the possible placements, it is the one Claude Sonnet 5.5 most often misreads as prompt injection, meaning malicious instructions arriving through tool output, so user text should never go there. Deliver mid-turn input as a user turn: in the user message that carries the `tool_result` blocks, append the words as a text block after the last `tool_result`.